SEP-2106, a Final Model Context Protocol (MCP) proposal created 2026-01-06, supports array tool outputs by pointing to production APIs that return arrays directly. The GitHub Events API returns arrays of event objects, the AccuWeather Search API returns arrays of location matches, and a standard REST collection endpoint such as `GET /users` returns `[{...}, {...}]`. Forcing wrapper objects creates friction for developers who integrate existing APIs like these with MCP.